**Is it OK to bulk-rewrite every `temperature=` into some pass-through option when upgrading to `anthropic` 1.x for Python?**

The pass-through exists, but apply it call by call. It is `extra_body`, a dict that the SDK merges into the request JSON as-is:

```python
client.messages.create(..., model="claude-sonnet-4-6", extra_body={"temperature": 0.2})
```

Use it only when three conditions hold together. The code sends API version `2023-06-01`. The pinned model accepts the parameter, as Claude Sonnet 4.6 does. The code visibly depends on the setting, such as a documented determinism requirement or an A/B test on temperature.

Any call that misses one of these should simply lose `temperature`, `top_p` or `top_k`. A blanket rewrite would produce 400 errors on Claude Opus 4.7 and later, and `2026-10-21` rejects the parameters on every model.